**Q: We already have a Server-to-Server OAuth app in Zoom, so I figured we'd reuse it for the MCP tools in the Claude Zoom plugin. Fine, right?**

Don't plan on it. The `zoom-mcp` skill in the partner-built Zoom plugin (anthropics/knowledge-work-plugins) warns: "Do not rely on Server-to-Server OAuth as a supported MCP auth model here."

The execution path it documents for Zoom MCP tool use in this plugin is a Zoom **General app** with **user-level OAuth**. That matches the quick start, where the token exported for the bundled connector is a user OAuth access token:

```bash
export ZOOM_MCP_ACCESS_TOKEN="your_zoom_user_oauth_access_token"
```

Set up a General app with user-level OAuth for the MCP tools instead of reusing the Server-to-Server app.